The Airwallex plugin for Claude, according to its Claude marketplace listing, lets users orchestrate actions across their Airwallex account in plain language. The listing gives three examples: setting up invoices from a PO (purchase order), onboarding suppliers from invoices, and checking the current cash position across currencies. It closes that list with "and more", so the three are examples and not the full set of actions.